A document-processing pipeline is one of the shapes that a Claude Managed Agents (beta) multiagent session supports. It has three roles. The extractor, a fast agent that could run on Claude Haiku 5.5, produces one JSON file for each input document. The verifier checks every JSON file against the document it came from. The lead agent applies the corrections and writes the final table to `/mnt/session/outputs/`. Each task needs its input and output paths, since threads share files but not conversation.